Hana, a graduate student, once lost a folder of figures to a careless recursive delete. She wants a reminder before that happens again in Claude Code.

The hookify plugin in Anthropic's claude-plugins-official repository shows a matching request as the example workflow of its `/hookify` command. The user types "/hookify Don't use rm -rf without asking me first". Claude asks, "Should I block this command or just warn you?" The user selects "Just warn", and Claude creates `.claude/hookify.dangerous-rm.local.md`:

```markdown
---
name: warn-dangerous-rm
enabled: true
event: bash
pattern: rm\s+-rf
---

⚠️ **Dangerous rm command detected**

You requested to be warned before using rm -rf.
Please verify the path is correct.
```

The frontmatter has no `action` field because `warn` is the default. Claude then confirms: "Created hookify rule. It's active immediately - try triggering it!"